With staff spread across several US states and a couple of other countries, the head of legal at a consulting firm wants one place showing which local rules apply where and which matters must be escalated. The cold-start-interview skill in Anthropic's employment-legal plugin (claude-for-legal repository) builds exactly that as its core output: a jurisdiction table.

The table has a row for each state or country in the company's footprint, meaning every place it has employees, and three columns:

| Jurisdiction | Special rules | Auto-escalate |
|---|---|---|

Special rules holds what is different about that place, and Auto-escalate lists the matters that get escalated there. The skill's reasoning is that employment law depends on jurisdiction; as it puts it, "The right answer in Texas is the wrong answer in California." The finished table becomes one of the key sections of the practice profile that setup writes.